**Q: Our Claude for Government role-change alert reads `actor.email_address` to show whose role changed, but it keeps showing the admin. Is this a bug?**

It's working as intended, and your alert reads the wrong field. In the Claude for Government Compliance API, `actor` is whoever performed the action, which on `user.role_changed` is the administrator. The person whose role changed is in the top-level `user_id` and `user_email`, while `old` and `new` hold the roles. This excerpt shows the split:

```json
"type": "user.role_changed",
"actor": {
  "type": "user_actor",
  "user_id": "usr_00000000-0000-0000-0000-000000000001",
  "email_address": "tenant-admin@agency.example.com"
},
"user_id": "usr_00000000-0000-0000-0000-000000000002",
"user_email": "person@agency.example.com",
"old": "owner",
"new": "primary_owner"
```

Point the alert at `user_email` for the affected user.